**I keep losing track of which git branch and folder I'm in during long Claude Code sessions. I looked through `/theme` for a way to show that at the bottom of the screen and found nothing. What am I missing?**

The `/theme` command handles colors, so it's the wrong place for this. The feature you want is a custom status line, which is how you customize what appears at the bottom of the Claude Code interface. Once you configure one, it can display the git branch and the working directory, which covers both things you lose track of. A custom status line can also show the current model or other context you'd like visible while you work. Use `/theme` to choose how Claude Code is colored, and a custom status line to choose what information sits at the bottom.